**I'm writing one parser for the workspace storage, retention, member and rate limit events. Which fields can I count on across all of them?**

In results from the Claude Compliance API's `GET /v1/compliance/activities`, those objects share a common set. Each one includes `actor` and a `workspace_id` string, neither marked optional. Each also has five optional fields: `type`, `id`, `created_at`, `organization_id` and `organization_uuid`, where the two organization fields can also be null. This holds for the External Storage attach and detach events, the data retention enabled and disabled events, the member events and the rate limit events. `actor` is a union of types such as `APIActor`, `UserActor` and `UnauthenticatedUserActor`. Fields like `user_id` or `model_group` belong only to particular types.